**`data.user_profile_id` as the input to a profile retrieval**

`data.user_profile_id` is the value that a platform needs from a `user_profile.program_status_updated` webhook event on Claude Platform. It names the user profile of the customer whose Enterprise Frontier Safeguards (EFS) status might have changed. The event holds no status of its own, so the platform puts the ID into a retrieval request:

```http
GET /v1/user_profiles/uprof_011CZkZCu8hGbp5mYRQgUmz9
```

In the returned profile, `programs.efs` holds the current EFS status. The C# and Go SDKs spell that field `Programs.Efs`.